**Scenario: the client process is killed with three calls outstanding**

A deployment restarts a Python worker that serves a Claude Managed Agents session. The worker runs Anthropic's reference custom tool loop (Python 3.11 or later, `anthropic` 2.19.0 or later, `beta.sessions`). At the moment it died, custom call A had been allowed and was running, custom call B had already been answered, and an `agent.mcp_tool_use` call C was waiting for approval. The new process has no memory of them.

```python
async with await sessions.events.stream(session.id) as stream:
    if (await sessions.retrieve(session.id)).status == "terminated":
        break
    seen.clear()
    calls.clear()
    states.clear()
    done = False
    async for event in sessions.events.list(session.id):
        track(event)
```

The stream opens first and the history is listed second, so no event can fall between the two. Some events may then arrive twice. `track`, the function that updates state, skips any ID in the `seen` set and adds an ID only when the event has a `processed_at` value.

Had the session's status been `"terminated"`, the loop would have exited here. It is not, so all state is rebuilt from the complete history. The same happens on an ordinary reconnect, which keeps the loop independent of whatever an earlier stream delivered.

Each call's next step comes from its recorded state, or from `evaluated_permission` when nothing is recorded:

- A is an `agent.custom_tool_use` call in state `allow`, so the tool runs again. Tools must be safe to repeat for this reason.
- B is closed, so nothing happens. A `deny` would have the same outcome.
- C is still `ask`, which prompts the user regardless of tool type. After an allow, the client runs nothing for C, because it executes only custom tools.

A custom call with any other permission value would raise `RuntimeError` instead of running.